**Q: We have a big data set and want lots of Claude analyst agents working on it at once, without copying it for every run. Is there a Managed Agents example along those lines?**

Look at the `archil/` demo among the Claude Managed Agents self-hosted sandbox quickstarts in Anthropic's claude-quickstarts repository. Each session runs in an Archil persistent sandbox, which is a microVM created through the Archil Python SDK, and a 70 GB SEC EDGAR data set is mounted as a shared disk. The host runs the `ant` CLI poller with a Python `on-work.py`. Every sandbox reads the same disk and checks out its own `reports/<session>/` directory for writing. That arrangement lets many analyst sessions run in parallel against one copy of the data.